An electronics retailer wants a comparison table built from a folder of manufacturer spec sheets for headphones. The developer's single agent reads every sheet itself, and its context fills up with reading long before the table is done.

A multiagent session on Claude Managed Agents (beta) fits this as a pipeline of specialists under a lead agent, each running in its own thread with a fresh context window:

1. A fast document extractor, for example on Claude Haiku 5.5, writes one JSON file per input document.
2. A verifier checks each JSON file against its source sheet.
3. The lead applies the corrections and writes the final table to `/mnt/session/outputs/`.

Each specialist is created with `client.beta.agents.create` in the Python SDK and listed by ID in the lead's `multiagent` config. Threads share the container's filesystem but not each other's conversation, so every task names its input and output paths. This shape suits a batch of documents; an agent answering one question at a time should not get extra checker agents.